Suppose a billing check tallies the text that a Claude API response displayed and finds fewer tokens than were charged. On a request with thinking, that gap is expected, because the charge covers all of Claude's reasoning regardless of whether it appeared in the response. Switching the thinking `display` value to hide the text alters the view and leaves the charge where it was. The figure to reconcile against is `usage.output_tokens`.